**My manager wants a one-paragraph answer: could Anthropic remove a field we depend on without us changing anything?**

Not while you keep sending the same API version. The Claude API is versioned through the `anthropic-version` request header, and for any given version Anthropic preserves the existing input parameters and the existing output parameters. The policy does leave room for growth inside a version: Anthropic may add new optional inputs and additional values in the output, add variants to enum-like output values, and change the conditions for specific error types. Anthropic's general position is that if you use the API as the reference documents it, your usage will generally not be broken. Removals have come with new versions. For example, `2026-10-21` removed `temperature`, `top_p`, and `top_k` from the Messages API.